**This looks like a typo: I'm told to use Anthropic's "inbound" IP ranges for an outbound firewall rule. Which is right?**

Both words are correct. When your network filters by IP address, the Claude Enterprise MCP tunnel stack's connections to Anthropic are allowed with an outbound rule on TCP 443, and the destinations for that rule are the ranges that Anthropic's IP addresses page lists as inbound.

The label doesn't mean you open anything toward your own network; the tunnel stack needs no inbound firewall rules. These ranges apply just to the connections to Anthropic, meaning the tunnel client's relay connections and the setup component's calls to `api.anthropic.com`. Registry and cosign destinations are separate.